Until now, a red-team scheduling tool has called Claude Mythos 5.2 through the Claude API. Its maker, an organization verified through an Anthropic verification program, is adding Microsoft Foundry and Google Cloud deployments, and a developer has begun writing a function to translate the model's name for each one.

For these targets there is nothing to translate. The model ID, the string that selects the model in a request, is identical on four platforms:

| Platform | Model ID |
| :-- | :-- |
| Claude API | `claude-mythos-5-2` |
| Microsoft Foundry | `claude-mythos-5-2` |
| Claude Models on Google Cloud (Google managed) | `claude-mythos-5-2` |
| Claude Models on Google Cloud (Anthropic managed) | `claude-mythos-5-2` |

One constant covers all four. Amazon Bedrock (bedrock-runtime) is the exception and uses `global.anthropic.claude-mythos-5-2`. Claude Mythos 5.2 remains limited to verified organizations on every platform.